A hair, nail, lash or barber salon that wants to manage client work by chatting with Claude has several recurring jobs: checking each stylist's day, spotting free times, booking or moving a visit, chasing a missed one, contacting clients who are due back, requesting honest reviews and planning posts. The Claude marketplace carries a plugin built around these tasks for salons that run their CRM from the chat. Its name is Beauty Salon CRM by MakeBox.